**`claude --cloud` errors about cloud environments**

*Ran `claude --cloud`, got "No cloud environment available". Coworker got "Could not create a cloud environment". Same bug?*

The causes differ, but the fix is the same. Claude Code normally creates a default cloud environment automatically if you have none.

* "Could not create a cloud environment" means that automatic creation failed.
* "No cloud environment available" means your Claude Code CLI predates automatic creation.

For either message, open claude.ai/code and add an environment from the environment selector. This advice assumes personal environments are allowed in your organization. If it has turned them off, choose an organization-shared or self-hosted environment instead.